An admin who is about to create a Stripe key for Claude Tag has a choice about what to connect at the start. Since the first credential added for a service from the **Claude's connectors** tab is on in every workspace and channel once saved, that initial choice has wide reach. For the Stripe connector, the suggested starting point to consider is Stripe's test mode.